# Code review: a Safety Cases polling job in Python

**Change under review:** a scheduled job for the Safety Cases API (beta, part of Anthropic's Compliance API). Safety Cases are cases that Anthropic sends an organization to investigate and answer. The draft filters on `created_at`, saves the last `next_page` token for its next run, and appends every result to a list.

**Comment 1: wrong timestamp.** Please filter on `updated_at`. With a `created_at` filter, the job never learns that a Safety Case it already read has since closed or received a Safety Notice, which is a message from Anthropic. That filter can also miss a brand-new Safety Case.

**Comment 2: the saved token.** `next_page` is a pagination value that works only inside the list result that produced it. Drop it when the run ends. The API refuses it with a 400 error if the filters or the order differ. The value to persist between runs is the largest `updated_at` read.

**Comment 3: appending creates duplicates.** Results overlap: Safety Cases slightly older than the time sent are included, and the same one reappears on closing or on getting a Safety Notice. Key the store on `id` and overwrite.

**Comment 4: `limit`.** A code comment claims that `limit=100` means at most 100 results per run. It sets the page size only, because the SDK's `for` loop keeps fetching pages.

Suggested shape, with a Console Admin API key on the Claude API:

```python
import os
import anthropic

client = anthropic.Anthropic(api_key=os.environ["ANTHROPIC_ADMIN_KEY"])
stored = {}  # stands in for your own store, keyed by id

cases = client.beta.compliance.review.cases.list(
    updated_at_gte="2026-11-23T18:15:34Z",  # largest updated_at from the last run
    order_by="updated_at",
    order="asc",
    limit=100,
)

for case in cases:
    stored[case.id] = case
```